# Self-test: caps and defaults in Linked billing

These exercises concern Linked billing, a beta feature of Claude Platform OAuth through which apps bill Claude API usage to a customer's organization. An app's spend cap limits, in US dollars, what that app can bill the customer each month.

**1. A customer has a $100 default cap and two linked apps without their own caps. Do they share the $100?**
No. The default applies in full to each such app, so each one has $100.

**2. A member clicks an app, **Edit spend cap**, then **Remove cap**. Is the app now unlimited?**
Only when the customer has no default cap. Otherwise the default takes over. A member with the Admin or Billing role sets it under **Default spend cap**, using **Set default** or **Edit**.

**3. Can an app's cap be $900 when the organization's Monthly spend limit is $600?**
Yes. The organization's limit, found under Spend limits (https://platform.claude.com/spending/spend-limits), governs all of its usage, and an app's cap may be higher. The approval page's phrase "monthly spend limit" means the app's cap, not this setting.

**4. Will the Claude Console accept $49.50?**
No, it takes whole dollars. The lowest value is $0 USD, which refuses every request, and there is no practical maximum once the app is live.

**5. A cap was raised ten seconds ago and requests still fail. Why?**
A cap change needs about a minute to apply.

**6. Does `linked_organization_spend_limit_reached` prove that the cap was hit?**
No. The organization's limit or a lack of credit that can pay produces the same error, so the customer should check all three.